A landscape architect's bookkeeper recently moved the firm off QuickBooks, where she checked for uncategorized lines every month end. In the new software she is unsure what counts as the list of transactions to review, or what marks an item as unfinished.

For a firm on Xero, the month-end-prep skill in Anthropic's small-business plugin answers both questions. It treats Xero as a ledger of record with its own register shape: bills, invoices and the bank queue. Xero also has its own attention signal, the skill's term for whatever shows that an item needs a look, and that signal is unreconciled bank lines. The mapping is in `reference/xero-reconcile.md`, a file that also covers the document-level duplicate scan and attachments. The skill has the scope of the Xero register stated in the close packet.